**Questions and answers: who calculates the premium when Claude uses a quote tool?**

*Can a support agent built on the Claude API do more than repeat static policy text?*
Yes. Client-side tool use lets Claude take actions and fetch information dynamically. Planning for it begins with an inventory: write down every external tool or API that the prompt should use. Anthropic's car insurance example starts with just one, a quote calculator.

*If the tool is called `get_quote`, does Claude compute the quote?*
No. The definition sent to the API performs no calculation. It signals to the application that a tool should run with the arguments Claude specifies, and the application executes its own code, such as a request to an HTTP endpoint or a database lookup.

*What does a definition contain?*
It has three keys: `name`, `description` and `input_schema`. The schema declares `"type": "object"`, maps each parameter to a `type` and a `description` under `properties`, and names the mandatory parameters in `required`. In Python:

```python
{
    "name": "get_quote",
    "description": "Calculate the insurance quote based on user input. Returned value is per month premium.",
    "input_schema": {
        "type": "object",
        "properties": {
            "make": {"type": "string", "description": "The make of the vehicle."},
            "model": {"type": "string", "description": "The model of the vehicle."},
            "year": {"type": "integer", "description": "The year the vehicle was manufactured."},
            "mileage": {"type": "integer", "description": "The mileage on the vehicle."},
            "driver_age": {"type": "integer", "description": "The age of the primary driver."},
        },
        "required": ["make", "model", "year", "mileage", "driver_age"],
    },
}
```

*Which of those parameters are optional?*
None of them. All five appear in `required`: two strings (`make`, `model`) and three integers (`year`, `mileage`, `driver_age`).

*Is `model` in that schema the Claude model name?*
It is not. Inside `get_quote`, `model` means the model of the vehicle being insured.